Daffy, according to the Claude marketplace listing for the Daffy MCP plugin, is a donor-advised fund: "one account for all your giving". The listing describes four parts to it. A member adds cash, stock or crypto, gets the tax deduction at the time of contributing, invests the fund to grow tax-free, and gives to any of 1.5 million+ US charities whenever ready.